Correctness, as the Engineering plugin's code-review skill defines it in Anthropic's knowledge-work-plugins repository, is a review dimension with five items. The first is edge cases, with empty input, null and overflow given as examples. The others are race conditions and concurrency issues, error handling and propagation, off-by-one errors, and type safety. The skill reviews correctness together with security, performance and maintainability.